**Built-in tool search from model providers and MCP hosts**

Built-in tool search is a native capability that some model providers, including OpenAI and Anthropic, already offer. A developer adding progressive discovery (on-demand loading of tool definitions) to a Model Context Protocol (MCP) host may prefer the platform's tool search over a custom implementation when it is available. Building your own makes sense in two cases: the provider doesn't offer one, or you need specialized retrieval logic such as domain-specific ranking or access-control filtering.